**Deciding what to do with a blob while writing a trace**

A runner logging an eval conversation for a Claude-powered app may meet an image or other binary content. Embedding the bytes, raw or base64-encoded, is ruled out, as the file swells and the display becomes unreadable. If the content has no value at all, a short marker like `<[binary: 12kB]>` can take its place. In every other case the payload is saved separately, as a sidecar file.